`DELETE` calls to the Compliance API can hard-delete content, meaning that the content is not retained and the deletion is permanent. The caller of the endpoint controls this, and no recovery window follows. Any workflow that might issue a hard-delete, such as one that enforces data loss prevention rules, should retrieve the target content and archive it before making the call.